**Q: I've only ever run one Claude Code session at a time and jumped straight into coding. What should I learn for running things side by side and for planning first?**

For parallel work, learn three things: `claude --worktree`, `/batch` and `isolation: worktree`. Claude Code supports git worktrees natively, and the Claude Code team calls running 3–5 sessions in parallel, each in its own worktree, the biggest productivity unlock. You can start one like this:

```
claude --worktree
```

For planning before you build, the key tools are Shift+Tab, `/effort max` and `claude --name`. To confirm which commands your session actually offers, run `/help`.